A hobbyist contributor has finished a change to the Anthropic SDK for Ruby and wants to catch style and type problems before sharing it. He is unsure whether he must install the checking tools by hand.

He does not need to. In anthropics/anthropic-sdk-ruby, this command lints and typechecks:

```bash
$ ./scripts/lint
```

The script runs the linters and type checkers from a separate bundle, defined by `lint/Gemfile` and `lint/Gemfile.lock`, and it installs that bundle's gems if they are missing. It works on the version in the `.ruby-version` file, which is the oldest Ruby that the library supports.

To format the code and fix all lint issues automatically, he runs a second script, which uses the same bundle:

```bash
$ ./scripts/format
```